**Well-behaved code that still has work to do**

An application can resend assistant turns verbatim, hold `system` and `tools` fixed, and add every update at the end, yet still fall short of "nothing to change" on a Claude model with preserved thinking, such as Claude Sonnet 5.5. One gap appears when something rewrites requests in transit. Another appears when the app uses the MCP connector without pinning the tool list of each server. Closing both gaps is what makes append-only habits sufficient for the prefix check, Claude Platform's comparison of the content ahead of returned thinking blocks.